Juno's Claude-based agents work from the health data each person chooses to share. Users upload their medical history, records, diagnoses and medications directly into the chronic illness app, and it pulls in data from connected devices and wearables where available. A Gmail connection, newly available when the Juno case study was written, lets users import test results and referral letters from their inboxes. Direct integrations with health systems' electronic records were still in development at that time.